**`calculateUrgency(email)`**

`calculateUrgency` is a TypeScript helper in `smart-urgent-detector.ts`, an example listener of the email-agent demo in `anthropics/claude-agent-sdk-demos`. It adds points from subject keywords, body keywords, the sender and the email's age, then caps the total at 10.

```typescript
function calculateUrgency(email: Email): number {
  let score = 0;

  const subject = email.subject.toLowerCase();
  const body = email.body.toLowerCase();

  if (subject.includes("urgent")) score += 3;
  if (subject.includes("asap")) score += 3;
  if (subject.includes("critical")) score += 4;
  if (subject.includes("important")) score += 2;
  if (subject.includes("deadline")) score += 2;

  if (body.includes("urgent")) score += 1;
  if (body.includes("immediately")) score += 2;
  if (body.includes("by end of day")) score += 2;
  if (body.includes("deadline")) score += 1;

  if (email.from.includes("boss@")) score += 2;
  if (email.from.includes("ceo@")) score += 3;

  const now = new Date();
  const emailDate = new Date(email.date);
  const hoursAgo = (now.getTime() - emailDate.getTime()) / (1000 * 60 * 60);
  if (hoursAgo < 1) score += 1;

  return Math.min(score, 10);
}
```

The subject and body are lowercased before matching, while `email.from` is checked as it is.